The Meeting SDK Android 5-Minute Preflight Runbook is a checklist in the partner-built Zoom plugin for Claude, a plugin for planning, building and debugging Zoom integrations. It is stored as `RUNBOOK.md` in the plugin's `skills/meeting-sdk/android` folder, inside the GitHub repository anthropics/knowledge-work-plugins. Its stated use is to be run before deep debugging of a Zoom Meeting SDK integration on Android.